**Seeing what Claude Code will change before it edits anything**

An engineer who is wary of letting AI touch production code usually wants to read the intended changes first and approve them. Claude Code supports that order of work: Claude lays out what it means to change, and execution follows your approval. The feature is called plan mode, and the keyboard shortcut that enters it is **Shift+Tab**. Demonstrating it on a real file is a practical way to answer a colleague's concern about unreviewed changes.